**Q: I've been assuming ULN means Upper Limit of Normal in protocols from the clinical trial protocol skill. Is that how it's defined there?**

Yes. The example abbreviation list in Step 4 of the clinical trial protocol skill, from Anthropic's life-sciences GitHub repository, expands ULN as Upper Limit of Normal.

It covers other clinical and laboratory shorthand too. ALT is Alanine Aminotransferase and AST is Aspartate Aminotransferase. ANC stands for Absolute Neutrophil Count, and CrCl for Creatinine Clearance. LVEF is Left Ventricular Ejection Fraction, QTc is Corrected QT Interval, and WOCBP is Women of Childbearing Potential. All of these are sample entries; the list that Claude writes into a given protocol is meant to be complete and specific to that protocol.